Writing a desktop agent in TypeScript or Python raises an early question: should the code that interprets Claude's requested actions and assembles the replies be written by hand? For computer use on the Claude API, those two languages have a better starting point. A beta class in the SDK does the parsing of every action and constructs the matching result. It is the computer toolset class.